**After fixing the renamed imports for `anthropic` Python SDK 1.x, I'm left with a prompt builder that references `anthropic.HUMAN_PROMPT` and `anthropic.AI_PROMPT`. Did they move to another module?**

They did not move. Both constants are removed in 1.x with no replacement, which sets them apart from removed names like `anthropic.Transport` (now `httpx2.BaseTransport`) or `READ_MAX_BYTES` (now `DEFAULT_MAX_FILE_BYTES`). No rename will repair your prompt builder, so the code that uses the constants has to be reworked.

Check the model while you are there. Code still on Text Completions usually pins a retired model such as `claude-2.x` or `claude-instant-*`, which returns a 404 on any SDK version. Keep a model that is still served, or otherwise switch to `claude-opus-5-6` and validate your prompts against it.